**Listing an MCP App view's tools with hand-written schemas**

When an MCP App view (one rendered instance of the app's UI in Claude) defines its tools in plain JSON Schema, it provides them through an async function that resolves to `{ tools: [...] }`. For a shopping list, the array holds an `add_item` definition whose input is an object with one required string property, `name`. This TypeScript function is assigned to the MCP Apps SDK handler `app.onlisttools`:

```ts
app.onlisttools = async () => ({
  tools: [{
    name: "add_item",
    title: "Add item",
    description: "Add an item to the shopping list that is open in this view.",
    inputSchema: {
      type: "object",
      properties: { name: { type: "string", description: "The item to add" } },
      required: ["name"]
    }
  }]
});
```